The CSV export on Claude Console's Usage page lists an account's Claude API usage broken down by API key and model. Getting it takes three steps: open https://platform.claude.com/spending/api-usage, click **Export**, and review the downloaded file. Its main use in a model migration is spotting traffic to deprecated models, meaning models that still function but that Anthropic no longer recommends. Because usage is tied to individual API keys, a developer can decide which updates to newer models come first and finish them before the retirement date, after which requests to the old model fail.